Priya manages operations at a small furniture wholesaler. Colleagues keep messaging her with questions like "who earns what in Sales?", and she writes each database query by hand. She wants coworkers to type plain English and get answers from the data.

The Claude Cookbook notebook "How to make SQL queries with Claude", published March 3, 2024, covers this pattern. It uses the Anthropic Python SDK with the model `claude-opus-5-5` and works in three stages. First, it creates a test SQLite database with sample employee data. Next, it sends Claude the database schema, meaning the table's column names and types, together with a natural language question, and Claude replies with a SQL query. Finally, the Python code runs that query against the test database and prints the rows. Priya can follow those stages on the sample data to see how Claude turns a question into SQL.